**Why is the terminal asking about a tool call?**

Two situations leave a tool call in a Claude Managed Agents session waiting on you: its policy is `always_ask`, or its policy is `auto` and the server came to no determination. You can accept the call, refuse it, or refuse it with an explanation for the agent. In `ant beta:sessions connect` (`ant` CLI 1.32.0 onward), those options appear as **Yes**, **No**, and **No, and tell the agent why** under the prompt **Allow tool call?** The answer goes out as a `user.tool_confirmation` event, whose `deny_message` holds the typed explanation.